**Q: Claude finished a computer use run and gave me a tidy pass/fail report. I can take that as final, right?**

Treat the report as something to review. Best practice for computer use, the feature that lets Claude control a desktop environment and perform tasks itself, is to review Claude's findings after a run and verify important results manually.

On a testing task, Claude documents specific details about what passed or failed and provides a summary report with actionable findings, which tells you where to look. Suppose Claude reports that an autocomplete dropdown appears at the top of the page after backspace is pressed. If that result matters to you, open the application, repeat the steps and confirm the behavior yourself. The same applies to an important pass.